A hookify rule is stored in its own file, named on this template:

```
.claude/hookify.{rule-name}.local.md
```

The hookify plugin's `/hookify` command sets a convention for the rule name. It uses kebab-case, it is descriptive, and it starts with an action verb: block, warn, prevent or require. The examples given are `block-dangerous-rm`, `warn-console-log` and `require-tests-before-stop`.